**"Extension Maintainer approval" in SEP-3392**

"Extension Maintainer approval" has a precise meaning in SEP-3392, the Model Context Protocol (MCP) Extension Lifecycle proposal created 2026-09-25. It refers to a pull request approved by at least one Extension Maintainer who did not author it. An Extension Maintainer is a repository maintainer listed in the extension's `MAINTAINERS.md`. These maintainers SHOULD also coordinate changes through the associated Working Group or Interest Group and follow that group's decision-making process.